**Q: Claude Code just told me `You are not signed in to your organization's gateway`. I've never had a gateway key, so what am I supposed to sign in with?**

Use your company account. The message relates to company sign-in, a setup in which developers authenticate to the organization's LLM gateway through its identity provider instead of with a gateway key. It requires Claude Code v2.1.347 or later.

How you start depends on where you are. If you're looking at the **Sign in to your organization's gateway** screen, press Enter. If you're already inside a session, run `/login`. In the terminal, you finish on the page that opens in the browser. Afterward, the `Gateway sign-in` line in `/status` names your account.